**Habit says to append the assistant message the moment it arrives. Is that fine when Claude calls the async `wait` tool?**

Delay it. With async tools on the Claude Messages API, your application holds a `wait` call, leaving it unanswered while slow work runs. If you store the response first and an error hits during the hold, `messages` ends up with a tool call that has no result. Store the response after the hold, together with the results. In Python, using your own helper functions:

```python
late_results = take_finished(limit)  # the hold
# build first_results: one result per call in this response, wait included
add_response(response.content)
add_results([*first_results, *late_results])
```

`take_finished` waits up to `limit` seconds and returns final results of finished calls. The two `add_` helpers write the assistant and `user` messages.